A developer on a CRM team wants record deletions to need approval. He tried putting the rule in the same list where he registers his tools with `createSdkMcpServer()`, but that `tools` option accepts tool definitions, not policy entries.

For an in-process MCP server in the TypeScript Agent SDK, the policy goes in a separate `tools` list on the server's config. He spreads what `createSdkMcpServer()` returns into an object under `mcpServers` and adds the list beside it:

```typescript
const records = createSdkMcpServer({ name: "records", tools: [deleteRecord] });

const options = {
  mcpServers: {
    records: {
      ...records,
      tools: [{ name: "delete_record", permission_policy: "always_ask" as const }]
    }
  }
};
```

Here `deleteRecord` is the definition made with `tool()`, and the entry uses the bare tool name. `always_ask` requires approval, and `always_deny` blocks the tool. The list needs Agent SDK v0.3.301 and Claude Code v2.1.301 or later; an older executable ignores it, leaving both policies unenforced.